# Self-test: listing plugins with the Plugins API

Answer each item before reading the solution. All of them concern `GET /v1/organizations/plugins` in a Claude Enterprise organization, called with an Enterprise Admin API key. The Plugins API is closed to Claude Console organizations and to organizations with HIPAA readiness enabled.

**1. With no filters, whose plugins are returned, and in what order?**
Those in the organization's marketplaces together with those in members' personal marketplaces. They are sorted by `created_at` descending, and the call needs the `read:plugins` scope.

**2. The organization owns 45 plugins. How many lines does this Python SDK loop print?**

```python
client = anthropic.Anthropic()

plugins = client.organization.plugins.list(owner_type="organization", limit=20)

for plugin in plugins:
    print(f"{plugin.id}: {plugin.name}")
```

It prints 45. Iteration fetches more pages automatically as they are needed.

**3. Which `owner_type` value selects plugins in personal marketplaces, and how do you narrow to one person?**
Use `user` (the other value is `organization`). For one member, pass `owner_user_id` with an ID prefixed `user_`. It works after the member leaves the organization too.

**4. A request sets both `marketplace_id` and `created_at[gte]`. Must a plugin match one or both?**
Both, since filters combine with AND.

**5. What happens if that `marketplace_id` matches nothing in the organization?**
The response is an empty page, not an error. An unmatched `owner_user_id` behaves the same way.

**6. Which date filters exist, and in what format?**
`created_at[gte]`, `created_at[gt]`, `created_at[lte]` and `created_at[lt]`, each taking an RFC 3339 timestamp.

**7. You listed plugins on Monday. Does `created_at[gt]` set to Monday's run time reveal every newcomer?**
No. A plugin might enter the list carrying a `created_at` from before Monday's run. Pull the full list again and look for `id` values that Monday's list lacked.